A robotics student, Mei, has an arm64 Linux box in her lab and a Windows workstation in the office, and she wonders which of them Claude could work on from her laptop in the library.

Either one is a candidate for an SSH session in Claude Desktop, which runs Claude Code on a remote machine while she works in Desktop on her own computer. The first test is simple: she must be able to log in to the machine with `ssh` from a terminal on her laptop. The remote machine must also run Linux, macOS, or Windows on x86_64 or arm64, and meet Claude Code's system requirements. Her arm64 Linux box fits the platform rule. The workstation's operating system is supported too, but some things work differently when the remote machine runs Windows, so she should check those differences before choosing it.